Mei is a data analyst whose Python job refreshes a sales dashboard each morning from a Model Context Protocol (MCP) server. She has been pasting a fresh token into the script by hand. IT has now given her an application ID and secret.

The MCP Python SDK's `ClientCredentialsOAuthProvider` uses those credentials under the OAuth Client Credentials extension, which authenticates programs without a user, and the SDK fetches and refreshes tokens automatically:

```python
from mcp.client.auth.extensions.client_credentials import (
    ClientCredentialsOAuthProvider,
)

provider = ClientCredentialsOAuthProvider(
    server_url="https://mcp.example.com/mcp",
    storage=InMemoryTokenStorage(),
    client_id="my-service",
    client_secret="s3cr3t",
    scope="read write",
    issuer="https://auth.example.com",
)
```

`InMemoryTokenStorage` is a class Mei writes herself, with async `get_tokens`, `set_tokens`, `get_client_info` and `set_client_info` methods. `issuer` pins the authorization server that may receive the credentials. Because the secret is long-lived, she keeps the real one in a secrets manager, rotates it on a schedule and requests only the minimum permissions.